An IT administrator at a publishing company went to switch a Claude Code on the web feature off for the organization and could not find the toggle where he remembered it. He suspected it had been removed.

The toggle was the admin Routines on/off setting, and it had been relocated. Claude Code 2.1.280 changed it to live at this path:

Admin settings → Capabilities → Remote sessions

The administrator has two ways to reach it. He can follow that path through Admin settings, or he can start from the Claude Code admin page, which links to the setting's new location as of the same release. Either route leads to the control that turns Routines on or off.